# The plan usage breakdown in Claude Code's `/usage` command

On a Pro, Max, Ultra, Team, or Enterprise plan, running `/usage` at the Claude Code prompt shows a breakdown of what counts against your plan limits. It has three parts.

**Attribution** divides recent usage among skills, subagents, plugins, and individual MCP servers, each shown as a percentage of the total. An MCP server is credited only with the requests that consumed one of its tool results. Versions before v2.1.222 assigned every request after a single call to that server, which overstated its share.

**Recommendations** are suggested changes, one per row. Every row opens with a share of recent usage of at least 10%:

```text
25%  Trim ~/code/api/CLAUDE.md · 49k tokens per request
```

The 25% is the portion of usage the row applies to. It is not a predicted saving. A single request can count toward several rows, so the shares can add up to more than 100%.

**Loops**, which requires Claude Code v2.1.242 or later, lists the heaviest `/loop` or other session-scoped scheduled tasks that ran recently in terminal sessions. Rows are ordered by total tokens, and the remaining tasks appear as a count. Each row gives how often the task fires, the number of runs, total and per-run tokens, and the time of the last run.

Press `d` for the last 24 hours or `w` for the last 7 days. All of these figures are approximate. Claude Code computes them from local session history on the current machine, which means work done on other devices or on claude.ai is not included.